**Ordering requests to get more prompt cache hits**

When Claude generates context for chunks before they are embedded, all chunks of one document share the same large input: the document itself. Prompt caching can reuse that input, and the Claude Cookbook contextual retrieval guide (September 13, 2024) states that the cache lasts 5 minutes. To get the most cache hits, its Python ingestion code submits all chunks of one document before moving to the next. The outer loop runs over documents and the inner loop over their chunks, an approach the guide calls processing document-by-document.

```python
for doc in dataset:
    for chunk in doc["chunks"]:
        futures.append(executor.submit(process_chunk, doc, chunk))
```